No computed design should be called a binder, and designs should not be ranked by "affinity", in a report that describes its numbers honestly. An interface score reflects how confident a structure predictor is in the interface it modelled, and developability values are descriptors set beside reference proteins, left without a pass or fail mark when the literature offers no threshold. Whatever went unassessed is listed at the end of the dossier. Anthropic's Binder Gauntlet guide for de novo miniprotein binders sets this reporting standard.